Running advertising campaigns on several platforms by natural-language request is the purpose of one plugin in the Claude marketplace. The platforms it spans are LinkedIn Ads, TikTok Ads, Meta Ads and Google Ads, and its listing describes the job as cross-platform ad management. That plugin appears under the name Adspirer, and its full product name is Adspirer Ads Agent.